The stored MCP result and the text that the model reads are two separate quantities in self-hosted Claude Managed Agents. When a tool from a Model Context Protocol (MCP) server returns data, your server keeps as much as 8 MiB of it. Long results are shortened, so the model's view may cover only part of what was kept. Lowering `mcp.max_result_bytes` in the MCP server settings reduces the stored amount.